**Q: I saw a colleague type `/tui classic` in Claude Code. I've always used `/tui default` to get out of fullscreen, and I think that still does the job. Am I right?**

You are right: `/tui default` still works. Claude Code 2.1.327 added `/tui classic` as the name for the non-fullscreen renderer, the display mode that does not take over the full screen. Both commands refer to that renderer:

```
/tui classic
/tui default
```

Your colleague is using the name that arrived in 2.1.327, and you are using the earlier one, which that release kept working. Nothing in version 2.1.327 forces you to change the habit.